A consultant was sent a repository URL and asked to look for bugs. To get the code quickly, she fetched the URL into an empty repository and checked out `FETCH_HEAD`. When she asked Claude Code for a deep cloud check, it refused.

Her checkout is a detached HEAD, meaning it points at a commit and not at a branch, and it has no branches or other refs at all. Ultrareview, the research preview multi-agent code review in Claude Code, refuses such a checkout and suggests creating a branch first. She creates a branch and then reruns the command in an interactive session:

```text
/code-review ultra
```

If the repository has no base branch to compare with, ultrareview falls back to reviewing every tracked file. That fallback requires a full clone, applies the usual size limits, and in an interactive session starts once she confirms in the launch dialog.